**Claude Tag as Anthropic's CI/CD first responder**

Claude Tag had served for several months as the on-call first responder for CI/CD failures at Anthropic when Sachin Malhotra, an engineer on the Continuous Integration team, wrote about it on August 18, 2026. By Malhotra's account, Claude authored the first situation report in every recent incident that had one. He said its first analysis was typically published within 15 minutes.